A plant manager chairs the morning meeting with the floor map on screen. One machine was missing from last night's export, and he does not want the room chasing a failure that never happened or taking old numbers as current. The floor view in Claude for Manufacturing's daily-production-report skill, a schematic showing each machine's figures in place, is designed to prevent both errors. The first is a machine with no export row drawn red at 0% OEE, which a meeting would read as a breakdown. Such a machine instead reads *no data* in neutral grey, is excluded from every average, and is named in the list under the schematic. The second is a schematic that looks live but is a day old. The schematic therefore sits below the freshness banner and carries the line "State as of the last export, [timestamp]. Not live."